Lucía built a locked-down container for her team's development work, with outbound traffic denied by default. The first time she starts Claude Code inside it, setup reports that it is unable to connect to Anthropic services.

That report comes from Claude Code's first-run setup connectivity check. When the check can't reach `api.anthropic.com` or `platform.claude.com`, it points to Claude Code's network access requirements: a list of hosts that must be reachable.

The fix is to allowlist the required hosts in both the proxy configuration and the firewall rules, which matters especially in containerized or restricted network environments like hers. She starts with the two hosts that the check names: `api.anthropic.com` carries Claude API requests, and `platform.claude.com` handles Anthropic Console authentication and OAuth tokens for claude.ai accounts. She then adds hosts for what the team uses, such as `claude.ai` for claude.ai account authentication.